The Claude Console is Anthropic's development environment for building and testing with Claude. Customers of the Claude Platform on AWS get access to it, as Anthropic stated when announcing general availability on May 11, 2026. The Console includes management for agents, skills, environments, vaults, observability tools and more.